During live chess broadcasts, a commentary tool built on Claude Opus 4.6 writes analysis after each move. The text is good, but it often finishes appearing after the players have moved again. The developer would pay more for words that arrive sooner and does not want to change models.

Fast mode addresses this. Anthropic launched it on February 7, 2026 in research preview for Claude Opus 4.6. It provided significantly faster output token generation, up to 2.5x as fast, and was controlled through the `speed` parameter on the request.

Two conditions came with the launch. Fast mode carried premium pricing, so the broadcaster had to weigh the higher cost against the shorter wait. Access at launch also went through a waitlist. The 2.5x figure was an upper bound on output generation speed.